**Design note: what the Claude Code sandbox's filesystem limits cover**

*Baseline.* With no configuration, Claude Code's sandbox is wide for reads and narrower for writes. A sandboxed command can read most of the filesystem, and that includes credential files that aren't hidden by default. Writable locations include the working directory, the per-user temp directory, `/tmp/claude`, and any directory brought in through `--add-dir`, `/add-dir`, or `permissions.additionalDirectories`.

*Adjusting it.* The `sandbox.filesystem` object widens or narrows that baseline and may appear in user, project, local, or managed settings. Its path arrays are `allowWrite`, `denyWrite`, `denyRead`, `allowRead`, and `ask`. It also carries the Booleans `allowManagedReadPathsOnly` and `disabled`, the second of which switches filesystem isolation off. Left unset, as it is by default, the object changes nothing and the baseline limits hold.

*Where enforcement happens.* Claude Code applies the lists at the OS sandbox boundary. A limit therefore binds the sandboxed command and every subprocess it launches, so tools such as `npm`, `terraform`, and `kubectl` fall under the same lists.

*Commands that leave the sandbox.* These lists describe sandboxed commands. With `sandbox.allowUnsandboxedCommands` at its default of `true`, Claude can retry a command outside the sandbox using the `dangerouslyDisableSandbox` parameter. A prompt for that retry is not guaranteed, since it depends on the permission mode and the permission rules in force. A design that relies on a person reviewing Bash retries in auto mode or `bypassPermissions` mode should include an ask rule for `Bash(dangerouslyDisableSandbox:true)`.